# How to Check a Compaction Block Before Sending It to the Claude Messages API

A `compaction` block in the Claude Messages API is a block that a conversation returns and that a client can send in `messages`. Its fields include `content`, `signature` and `tool_changes`. Each check below matches an `error_code` that the API returns with HTTP status 400.

1. **Count the blocks.** When `messages` holds more than one `compaction` block with content, the error is `compaction_block_ambiguous`. Send only the block that the conversation returned last.

2. **Check the position.** The block belongs at the very start, as the first block of the conversation, and outside any `system` message. Breaking either rule gives `compaction_block_misplaced`.

3. **Leave the signature intact.** A `signature` that does not verify gives `compaction_signature_invalid`.

4. **Leave the text intact.** The `signature` records the block's text, and `content` that differs from that text gives `compaction_content_mismatch`.

5. **Leave the tool changes intact.** If `tool_changes` differs from what was returned with the block, the error is `compaction_tool_changes_mismatch`.

6. **Look at the last turn.** A compaction request that ends on an unfinished `assistant` turn gives `compaction_incomplete_turn`.

7. **Confirm that there is material to work on.** When `messages` holds no `user` or `assistant` content to summarize or adopt, the error is `compaction_nothing_to_summarize`.

Each of these errors has a `details` object that repeats the code. For step 2, `CompactionBlockMisplacedErrorDetails` has this shape:

```json
{"error_code": "compaction_block_misplaced"}
```